Each person in a Claude Enterprise organization holds one role in that organization, for example user, organization owner, or primary owner. Custom roles reach members by another route, and that route is owned one level up, by the parent organization that holds the linked organizations. The things that tie members to custom roles are called groups.